**One full rewrite, then normal cache reads**

A single request that reads nothing from the prompt cache and writes the entire prompt at the 1-hour price (55 of 55 cases), followed by one that reads it all (36 of 36): Anthropic saw this on the Messages API with Claude Haiku 5.5, Claude Sonnet 5.5, Claude Opus 5.5 and Claude Fable 5.1. System prompts given the 1-hour duration from the very first request stayed readable (12 of 12). The trigger was adding a turn while changing a conversation's cache duration from 5 minutes to 1 hour.